A consultant updates Claude Code on her laptop and gets a complaint about a line in her user settings file that she hasn't touched in a while. The line was meant to control messages arriving from other sessions, and it never drew a notice before.

The line sets `crossSessionInbound` to `"reject"`, a typo. Before v2.1.248, Claude Code ignored an unrecognized `crossSessionInbound` value without warning, so her mistake went unreported. From that version on, Claude Code warns that the key must be one of `"accept"`, `"hold"`, or `"refuse"`. In a user, project, local, or `--settings` file, the warning adds that the value was ignored and that cross-session messages can be held for approval while it is present. She sets the key to a valid value or removes it.